**Worked on the Claude API, partly inactive on Google Cloud**

Imagine a request that names two experimental features in two separate headers and gets both on the Claude API:

```http
anthropic-beta: feature1
anthropic-beta: feature2
```

Sent to one of the Google Cloud offerings, the same request activates at most one header's betas, because the remaining header is discarded. Merging the names with a comma fixes the layout:

```http
anthropic-beta: feature1,feature2
```

The platform with this single-header rule is Claude Models on Google Cloud (Google managed).